**The org rate limits response has two IDs per entry. Which one goes in the URL when I update a workspace?**

Use the entry's top-level `id`. The Set Workspace Rate Limits endpoint in the Claude Rate Limits API expects that value as `rate_limit_id`. The other `id`, nested in the `group` object and starting with `rlg_`, is the wrong one to pass.

The workspace list endpoint makes the distinction easy to see, because it labels the usable value `rate_limit_id`. In this excerpt, pass the first ID:

```json
{
  "rate_limit_id": "rlt_01NwFawrTvAijwqn8AjKVBPS",
  "group": { "type": "model_group", "id": "rlg_01Hq7YkP3mZ9dTwRx4cVbN2s" }
}
```

IDs vary between organizations, so look them up in each one you manage. Claude Platform on AWS doesn't support this update.